**"References, never documents"**

A quality register row in Anthropic's claude-for-manufacturing plugin follows the rule "References, never documents." The row holds the NCR (nonconformance report) reference and a one-line summary. It never holds the NCR itself, the 8D investigation, or anything taken from a redacted customer pack. Customer names and notification deadlines do appear in it, and that is why the register is internal. An example summary:

```yaml
summary: "True position 0.0061 in against 0.002 in max; heat H-4140-2291 ran on three work orders."
```